**What counts as proof that a Claude Managed Agents turn finished? We currently mark the job complete when the SSE connection closes.**

A closed connection proves nothing. The server-sent events (SSE) stream can fail, and it can also end with no error before the turn is over. Two events count: `session.status_idle` with a stop reason other than `requires_action`, and `session.status_terminated`. Reconnect until you read one. This Python sketch shows only the exit condition:

```python
done = False
while not done:
    with client.beta.sessions.events.stream(session_id=session.id) as stream:
        for event in stream:
            if event.type == "session.status_terminated" or (
                event.type == "session.status_idle"
                and event.stop_reason.type != "requires_action"
            ):
                done = True
                break
```

Add handling so that stream errors also trigger a reconnect. A stream delivers only events that occur after it opens.